**Q: Listing an org's blocked connectors in Anthropic's API: oldest first, right?**

No, the order runs the other way. The List Connector Request Blocks endpoint in Anthropic's beta organization API returns the organization's blocks with the most recently set one first. A Connector Request Block is the record that blocks one directory connector for an organization, so the top of the list shows the block that was set last. The call is a `GET` on the collection path, with no connector ID in it:

```
GET /v1/organizations/connector_request_blocks
```

To look at the block for a single connector instead, add that connector's `directory_connector_id` to the end of the path.